**My test harness copies one settings file, per-message effort values included, across all the Claude models I'm comparing for speed. Is that valid?**

Not for the per-message effort values. In a measured latency search for a Claude API workload, each combination of changes runs on several configurations, and a configuration is one mix of model, effort level and thinking setting. The sweep is built from the effort levels each model accepts, so levels chosen for one configuration can't be assumed to fit another.

Whenever a combination includes per-message effort, reset it to the levels that the configuration under test accepts. In your harness, that means making those values depend on the configuration and not leaving them fixed in the shared file.